**litigation-legal is the first claude-for-legal plugin I've installed. Where do my company answers end up?**

They go into a profile shared by all the legal plugins. When the litigation-legal `/cold-start-interview` skill finds no file at `~/.claude/plugins/config/claude-for-legal/company-profile.md`, it treats itself as the first plugin you have set up. After the orientation and the choice between quick and full setup, it asks the company questions and writes your answers to that shared profile, following the template at `references/company-profile-template.md` in the plugin root. It then continues with its own plugin-specific questions. The message it gives you is: "I've saved your company profile — the other legal plugins will read it and skip these questions."